Reporting open tabs is mandatory for a custom driver of Claude's browser use tool, and the TypeScript SDK's beta class `BetaAbstractBrowserToolset20260801` takes the report as a function given to the parent constructor. That function returns `{ tabs, state_changes }`, with each tab shaped `{ tab_id, title, url, active }`. Other options from the caller can be typed `Omit<BetaBrowserToolsetOptions, "browserState">` and spread alongside it. The option holding the function is named `browserState`.

```typescript
// Inside the subclass constructor; backend is your automation wrapper.
super({
  ...options,
  browserState: () => ({
    tabs: backend.tabs().map((t) => ({
      tab_id: t.id, title: t.title, url: t.url, active: t.id === backend.active
    })),
    state_changes: backend.drainChanges()
  })
});
```